**`client.join()` in the web Zoom Video SDK**

`client.join()` is the awaited method that enters a Zoom Video SDK session from the browser. As the Zoom plugin's Session Join Pattern documents it, the method takes four arguments. `topic` is the session name and must match the `tpc` value in the JWT. `signature` is the Video SDK JWT supplied by the server, `userName` is the display name, and `password` is an optional session password that the example's wrapper defaults to an empty string.

```javascript
async function joinSession(topic, signature, userName, password = '') {
  await client.join(topic, signature, userName, password);
}
```